**Troubleshooting: a migration eval favors the current model**

**Symptom.** A team is moving its Claude-powered application from one model to another. Its eval uses reference-match scoring, which compares each output with a stored expected answer called the gold output. The candidate model scores lower than the incumbent, the model currently in use, and the team is unsure whether the gap is real.

**What to check.** Find out how the gold outputs were produced. They may be human-written, human-verified, or saved from a model. If they came from a model, identify which one. Ask the eval's owner directly, and ask at the same time whether the inputs still resemble real traffic. Both questions belong with the audit of cases, runner and grader that should precede any reuse of an old eval set.

**Likely cause.** If the gold outputs were derived from one of the models being compared, reference matching rewards imitation of that model. The incumbent in a migration is the case to watch most closely: the score then reflects how much the candidate resembles the model it would replace.

**Fix.** State the problem openly, then prefer a rubric, which grades against written criteria, or a pairwise judge, which compares two outputs. The alternative is to have a person verify a sample of the gold outputs before relying on them.

**How much to keep.** If the inputs are sound and only the scoring is suspect, retain the inputs and rebuild the grading. Reuse the grading as it stands only when both the audit and the owner trust the eval. If the eval as a whole fails to earn trust, treat its cases as one of several places to draw inputs from.